Ski resorts are busy in January and quiet in June. One resort likes a vendor's snow-report writing app but wants to spend more on it in winter, less in spring, and perhaps drop it for summer.

The vendor's app uses Linked billing (Claude API, beta), under which the resort's Claude organization pays for the app's usage. In a typical setup, an Admin at the customer approves the app on Claude's approval page and sets a monthly spend cap for it, for example $200 USD. The cap limits what the app can bill the customer each month.

That first choice isn't permanent. The resort can later change the cap or unlink the app on its Linked platforms page at https://platform.claude.com/keys/linked-platforms, so the vendor can answer the seasonal question by sending that address.